**Q: My agent uses the MCP connector and a few Agent Skills. Since Bedrock has the same Messages API shape, it should all carry over, yes?**

The shared shape doesn't mean every feature is present. On the `bedrock-mantle` endpoint of Claude in Amazon Bedrock, three pieces of agent infrastructure are unavailable: Agent Skills, the MCP connector and programmatic tool calling. Your agent relies on two of the three, so it won't carry over unchanged.

Tool use in general is supported on `bedrock-mantle`, including the Bash, Memory and Text editor tools. These restrictions describe `bedrock-mantle` only. Claude Managed Agents on Amazon Bedrock has its own endpoint and its own list of differences, which you need to check separately.